An IP lawyer needs to know whether a network-use clause is enforceable in one jurisdiction, and the team's research tool comes back nearly empty. She does not want the gap papered over. The "No silent supplement" rule in the `/oss-review` skill of Anthropic's claude-for-legal ip-legal plugin tells Claude what to do when the configured legal research tool returns few or no results for a needed rule: report what was found and stop, without filling the gap from web search or model knowledge unasked.

Claude states the result count and where coverage is thin, then offers four options: broaden the search query, try a different research tool, search the web with results tagged `[web search — verify]` and checked against a primary source before relying on them, or flag the point as unverified and stop. A lawyer decides whether to accept lower-confidence sources.